Fast mode came to Claude Fable 5.2 and Claude Mythos 5.2 on the day they launched, November 9, 2026. It offered output up to 2.5x faster in Messages API requests, charged at premium pricing. The platforms were the Claude API, Claude Models on Google Cloud (Anthropic managed), Claude Models on Google Cloud (Google managed), and Microsoft Foundry. On Microsoft Foundry, fast mode was provided as a separate deployment.